**Where do the agent's built-in tools actually execute when I use Claude Managed Agents on Amazon Bedrock? Can I try them on my laptop?**

They execute in a sandbox, and you have two possible places for it: your own AWS account or your own machine. That makes a laptop a valid home for the built-in tools, which are collectively called the agent toolset.

In the Amazon Bedrock beta, the choice is made per session. When you create a session, its `environment_id` takes the Amazon Resource Name (ARN) of the sandbox. For your AWS account, that is the ARN of your Amazon Bedrock AgentCore Runtime or one of its endpoints. For your own machine, it is your Amazon Bedrock project's self-hosted environment ARN.